The Anthropic-to-proxy hop is the only part of a Claude Enterprise MCP tunnel's data path that the TLS session protects. This hop carries the MCP requests and the credentials inside them. A system that only forwards or logs it, such as Anthropic's content delivery network (CDN), can't read either one there. A routing fault can't send a request to another customer's proxy. The TLS session doesn't guarantee delivery, however, and a system between Anthropic and your proxy can drop traffic.